# How to continue a response that stops early with the Anthropic TypeScript SDK

Version 1.25.0 of the Anthropic TypeScript SDK, released on 2026-12-22, introduced resumption, which means continuing a response that stopped at a limit. It is a beta feature of the Claude API.

1. **Send the beta.** Include `resumption-2026-10-08` among the request's beta values.
2. **Enable `resumption`.** The beta value and the setting are used together to continue a response that stopped at a limit.
3. **Set the server's working time if needed.** `server_timeout_minutes` controls how long the server works on a request.
4. **Choose how the turn is resumed.** The 1.25.0 release added `betaAutoResumeMiddleware`, a middleware that resumes a turn that stops early. It also gave threads the ability to resume a turn from its token.
5. **Update the code that inspects stops.** In the beta types, 1.25.0 turned `stop_details` into a union, a value that can take one of several shapes. Check its type first, and read a refusal's fields only after the check shows that the value is a refusal.

Stop handling needs one more case. Version 1.24.0 (2026-12-21) added the `schema_enforcement_failed` stop reason, and 1.25.0 added `schema_enforcement_failed` to the beta `stop_details` types a day later. A project moving up from 1.23.0 or earlier meets both changes at once.

That same 1.24.0 release was also where the SDK gained the models `claude-opus-5-6` and `claude-sonnet-5-6`, thinking titles (beta), and the `cmek_not_approved` error code on message creation.